Text or an image can end up ahead of an async tool's late result (a follow-up `tool_result` for a call first answered as running) in two places within a Claude Messages API request. One is inside the very `user` message that carries the result, where the repair is to put the `tool_result` blocks first. The other is a separate `user` message directly before it, where the repair is to relocate that content behind the results or remove it. Both layouts draw the same 400 error, `` `tool_result` blocks must come before other content ``.